**Capping what a Managed Agents session can spend**

To hold a session in the Claude Managed Agents beta to $5 of spend at list prices, convert the figure to cents and write it as a string of digits: `"500"`. A $25.00 ceiling becomes `"2500"`. The limit is a hard one, and US dollars are the sole currency accepted. The value goes in `max_list_cost.amount` under the optional `budget` field when the session is created.

```json
{
  "budget": {
    "type": "limit",
    "max_list_cost": { "amount": "500", "currency": "USD" }
  }
}
```